Testing your choice against whatever would stop it avoids coming back to a stalled Claude Code task. Unpushed work is one such risk: `git status` shows the state of your checkout, and after pushing what Claude will need, you launch a cloud session by typing `claude --cloud` and then the task description. A machine that turns off is the other risk, and it applies to Remote Control, where Claude runs locally. Confirm that the computer will remain on, and open the session from the Claude app's Code tab before walking away.